An inquiry reaches Yuki's moving company from an office that matches her usual customer. It says they hope to relocate "fairly soon," which might mean a rush or might mean nothing. She could read it either way.

For borderline cases, the speed-to-lead skill in Anthropic's Small Business plugin gives Claude a rule: "When torn between two buckets, take the more attentive one." Here the choice is between Qualified (fits the profile, no time pressure, reply and book) and Hot (fits and shows urgency, route to a human now). Hot is the more attentive of the two, so the inquiry goes there.

The skill justifies this by comparing the two possible mistakes. Treating a qualified lead as hot costs the owner one glance. Treating a hot lead as qualified can cost the job. If the office turns out to be in no hurry, Yuki has lost only that glance.